**Questions and answers: letting staff ask Claude about your nonprofit's AI policy**

**What answers a question like "can I use Claude for this?"**
The Claude for Nonprofits plugin includes an AI use policy lookup skill that replies from your organization's own rules. Verified nonprofits get the plugin installed by default.

**Does anything need to be switched on?**
Yes. The organization must have Skills and Cowork turned on. Cowork is the mode where Claude takes a whole task and works through it across your files and connected tools.

**Where should the policy be stored?**
Save the signed version somewhere staff already have access, for example a shared Drive folder or the intranet.

**How does Claude find it?**
On a person's first question, Claude asks where the policy lives. The person either points Claude at the document through a connector or drops the document into the chat. When memory is on, Claude remembers the policy for next time.

**Can staff skip that first exchange?**
An Owner can add a line under Organization settings > Organization and access > Organization instructions, such as: "Our AI use policy is the document called AI use policy in the shared Policies folder".

**We have no policy yet. What do we start from?**
Anthropic provides an AI use policy template, along with a Google Docs version for anyone who doesn't have a Claude account. One page is enough for most organizations under 50 staff. For a fuller document, NTEN's AI for nonprofits resource hub offers two downloadable templates, one from NTEN and one from ANB Advisory Group, plus community examples. Larger organizations usually begin with one of those.